A contractor named Ines notices that her `/model` list in Claude Code is shorter than a colleague's, and a request for one of the missing models comes back with a 400 error. Both of them sign in to the company's Claude apps gateway with `/login`.

The gateway maps identity provider groups to policies and enforces model access on the server. In sessions signed in through `/login`, a request for a model that the policy doesn't grant returns 400, and the `/model` picker is filtered to the policy's `availableModels` allowlist. Ines sees only what her group's policy lists.

The restriction also covers the model that a session starts on before the developer picks one, so administrators should make sure sessions start on a model the policy allows. To use another model, Ines needs a policy that grants it.